Committing is what `/claude-api build-eval` recommends for a finished eval of a Claude app, and the reason is reuse. An eval is useful only if it can be run again: on the next model, on next quarter's traffic, or after the next prompt rewrite. Storing it in the repo keeps those reruns possible. The workflow also offers "Don't commit", which suits a one-off eval that the user has no plan to rerun.